A freelance developer named Tomás hosts his client projects on serverless platforms. A bookshop owner asks him for a small server that exposes her inventory to an AI assistant, and he wants to know whether it can live on the same kind of hosting as everything else he runs.

The fifth spec release of the Model Context Protocol (MCP), announced in Anthropic's Claude changelog on July 28, 2026, addresses his question. That release introduced what the changelog calls a stateless core. MCP had been a bidirectional stateful protocol, and it moved to a request/response model. According to the changelog, this shift is the reason MCP servers can deploy on serverless infrastructure and on edge infrastructure. For Tomás, a server built to the fifth spec release can be deployed on serverless infrastructure. At the time of the announcement, support was still rolling out across Claude products.